**Where do filenames go when a Claude prompt contains multiple files? And does my request sit inside the XML or outside?**

Filenames belong in a `<source>` subtag, and the request goes outside, after the closing `</documents>`. The outer `<documents>` tag holds one `<document index="n">` per file. Each of those contains `<source>`, any other metadata subtags you need, and the text in `<document_content>`:

```xml
<documents>
  <document index="1">
    <source>annual_report_2023.pdf</source>
    <document_content>
      {{ANNUAL_REPORT}}
    </document_content>
  </document>
  <document index="2">
    <source>competitor_analysis_q2.xlsx</source>
    <document_content>
      {{COMPETITOR_ANALYSIS}}
    </document_content>
  </document>
</documents>

Analyze the annual report and competitor analysis. Identify strategic advantages and recommend Q3 focus areas.
```

This layout is meant for long-context prompts (20k+ tokens) on current Claude models, including Claude 4.6 and later and Claude Haiku 4.5. Replace the double-brace placeholders with each file's content.